`Connection closed`, `Tool execution failed` and `ANTHROPIC_API_KEY is not set` are common error messages of the Kotlin tutorial client for the Model Context Protocol (MCP). For `Connection closed`, check the server path and run the server command directly to see whether it starts. For `Tool execution failed`, verify that the environment variables the tool requires are set. For `ANTHROPIC_API_KEY is not set`, check the environment variables, since the client reads the Anthropic API key from there.